**`/mcp` lists a tool that Claude can't call**

A Model Context Protocol (MCP) tool can show up under the `/mcp` command in Claude Code and still be unavailable to Claude. Select it in `/mcp` to display its full name, for example `mcp__<server>__<tool>`, and count the characters. Claude Code withholds tools with overlong names because including one would make the Claude API reject the request, and dropping it lets the rest of the server's tools keep working. The cutoff is a full name longer than 128 characters.